**Exercises with answers: restarts and approvals in Claude Managed Agents custom tools**

These problems assume a TypeScript client running the reference custom tool loop, Anthropic's pattern for answering custom tool calls (calls your code executes) in a Claude Managed Agents session through `client.beta.sessions`.

**1.** A tool named `append_row` adds a line to a spreadsheet. The client process is killed while the tool is running and then restarts. What happens, and what should change?

*Answer.* The loop rebuilds each call's state from the session's own events, which is how it survives a restart. A tool that was running when the process died runs again, so the sheet could get the row twice. Make the tool safe to repeat, for instance by checking whether the row exists before adding it.

**2.** A team removes API keys from everywhere a session's scripts can look, but a self-hosted worker's cloud credentials stay readable. Can a script still approve its own call?

*Answer.* Yes. The loop accepts the first processed `user.tool_confirmation` for a call from any sender. An API key, a Claude API access token or a self-hosted worker's cloud credentials each let a script send one. The preferred fix is to keep all three out of its reach.

**3.** The same team finds that it can't move those credentials. A call with `evaluated_permission` of `ask` now shows a processed allow. May the client run it?

*Answer.* Not on that evidence alone. The client should record its user's answer before sending it, then run the `ask` call only if that record allows it. If no recorded answer allows this call, the tool stays unrun even though the session shows an allow.